A card in the VS Code chat panel asking to approve a browser action is Claude Code's permission prompt for the Claude in Chrome integration. If you rarely see it, the session may be in Auto or Bypass permissions mode, where most browser actions can proceed unprompted. If you see it for most actions on sites you have not yet allowed, in a session that linked to the browser at startup thanks to **Enabled by default**, that matches the behavior of Manual mode or Accept edits mode.